# Decision guide: a new version or a new custom skill?

Custom skills for Claude are packages of an organization's own knowledge and workflows. The Claude Cookbook notebook "Building custom Skills for Claude" (October 15, 2025, Python SDK) contains an example of each path.

**Start by checking what the workspace already has.** The notebook's own helper `list_custom_skills` takes an `Anthropic` client and returns every custom skill:

```python
my_skills = list_custom_skills(client)
for skill in my_skills:
    print(skill["display_name"], skill["skill_id"],
          skill["latest_version_id"], skill["created_at"])
    if skill.get("updated_at"):
        print(skill["updated_at"])
```

The current version is in `latest_version_id`. An `updated_at` value is shown only for entries that have one.

**An existing skill does the job but needs wider coverage.** Create a new version. The notebook's Financial Analyzer skill, which calculates and interprets financial ratios, is extended with healthcare industry benchmarks this way. The order is fixed: change the skill's files first, then create the new version of that same skill.

**The change might need to be undone.** Versioning fits this case too, because it keeps a history of the skill's changes and makes rollback possible.

**The work is a different job.** The notebook handles valuation and risk analysis with a separate skill, the Financial Modeling Suite, alongside the ratio analyzer.

**The logic is too large for one file.** That alone is no reason to split it across skills. The Financial Modeling Suite, the most advanced of the notebook's examples, is a single skill made of multiple files with complex calculations.